Three tools appear on one Claude marketplace plugin page, and each has email in its name. They are `list_email_campaigns`, `get_email_campaign_analytics` and `get_email_overall_analytics`. The page they belong to is the listing for Insider One, the plugin whose Insider MCP gives AI-powered clients controlled, read-only access to Insider CDP and APIs through natural language.